**Teaching a workshop on Claude API agents tomorrow. If attendees remember only a few rules about thinking plus tools, which ones?**

Give them three habits for the tool loop, which is the cycle of calling Claude, running the tools it requests and returning the results.

First, read content blocks by `type`. A response can mix `thinking`, `text` and `tool_use` blocks, and a thinking block may be absent.

Second, send each response back whole. Editing or rebuilding thinking blocks inside the loop makes the API return a 400 error.

Third, only add to `messages`. Preserved thinking ties each thinking block to what came before it.

In the Python SDK, the second and third habits share one line:

```python
messages.append({"role": "assistant", "content": response.content})
```